Joaquín is setting up a sandbox for his hobby coding agent on the family Windows desktop, where his partner and daughter also have accounts. He has to decide whether to let sandboxed commands read from his user folder.

The README of Anthropic Sandbox Runtime (srt), whose Windows support is in alpha, says not to apply the profile read grant on a computer that more than one person has an account on. The grant goes to a sandbox group that exists once per machine, so sandboxed commands started by other local users could read the granted directories. Joaquín should install with `--skip-profile-grant`, or the equivalent option `skipProfileGrant: true`. If the grant is already there, he closes his running sandbox sessions and removes it:

```
srt-win profile forget
```

The sandbox works without the grant.